**Which browser actions Claude can call through the toolset**

Grouped by name, the available actions cover several areas. Navigation and tabs: `navigate`, `list_tabs`, `new_tab`, `switch_tab`, `close_tab`. Reading and locating: `read_page`, `get_page_text`, `read_console`, `read_network`, `find`. Forms: `form_input`, `file_upload`. Viewing: `screenshot`, `zoom`, `scroll_to`, `scroll`. Mouse: `left_click`, `right_click`, `middle_click`, `double_click`, `triple_click`, `hover`, `left_click_drag`, `left_mouse_down`, `left_mouse_up`, `mouse_move`. Keyboard: `type`, `key`, `hold_key`. The remaining two are `wait` and `javascript_exec`. Together they form the member list of `browser_toolset_20260801` in the Anthropic Python SDK.